For roughly a day, an OTLP endpoint may see uncompressed span requests from the Claude API even though earlier ones were gzip-compressed. The usual cause is that the endpoint rejected a compressed request with status `400`, `406`, `415` or `422`. After such a rejection, the API usually stops compressing later requests to that OpenTelemetry destination for about that long. Compressed deliveries are the ones that carry `Content-Encoding: gzip`.